**Per-device credentials versus shared secrets in an Office deployment of Claude**

How a credential reaches a user's machine depends on how the Claude for M365 deployment authenticates. With a cloud provider sign-in, the device itself obtains the credential and then uses it. When an administrator instead issues one credential centrally, copies of it end up on all users' devices. That second case describes a centrally issued gateway token or API key, and administrators should give it the same treatment as any shared secret.